Finding out why a Pushwoosh message failed, or getting analytics on campaigns and revenue, does not require writing SQL or leaving the chat, according to one plugin's listing in the Claude marketplace. The user asks the AI client in natural language, and the plugin connected to the Pushwoosh project handles the diagnosis or produces the analytics. That plugin is Pushwoosh ManyMoney.